`sqrt` is not supported by the example `calculator` tool in the Claude Cookbook "Tool evaluation" recipe (September 2025), and using it produced an error. In the sample report's quadratic task, the agent (the recipe's loop is set to `claude-sonnet-4-6`) worked around this by raising the value to the power 0.5 with the Python `**` operator. The expression below found the larger root of 3x² - 7x + 2 = 0 and returned 2.0:

```python
(-(-7) + ((-7)**2 - 4*3*2)**0.5)/(2*3)
```